An engineering lead has been told to pick an AI vendor and wants to rely on her own tests instead of sales presentations. Cox Automotive's selection process, described in Anthropic's case study, offers a pattern. When the company started exploring generative AI, it needed a solution that matched its rigorous standards for enterprise deployment. Early on, the team built a sandbox environment and used it to methodically evaluate major large language model providers through direct API testing. Claude stood out for its performance on three metrics: latency, cost and accuracy. The team particularly valued Claude's model family approach, which let it select Claude 3.5 Sonnet for complex tasks and Claude 3.5 Haiku for high-volume, rapid-response scenarios.